**A pull request without your name on it**

Chloe, a frontend developer, messaged Claude privately in Slack and asked it to fix a styling bug. The pull request arrived, but she isn't the author. She wonders whether the session ran under the team's shared access by mistake.

It ran under hers. A one-to-one direct message (DM) with Claude Tag, from a user who has connected a Claude account, runs with that user's credentials, and most of the work is attributed to the user. Pull requests are the exception: Claude authors them as the Claude GitHub App from DMs, the same as from channels. A repository's history shows the same author either way.

The author name doesn't widen access. Chloe's DM session can still work only with repositories connected on her own account, so a repository has to be connected there for Claude to change it from her DM.